A journal reviewer checking a benchmark asks how the authors know their "negative" proteins really fail to attach to the target.

For Binder Gauntlet's PD-L1 back-test (`backtests.md`, Anthropic's anthropics/life-sciences repository), the answer is that it is presumed. The page's authors write that, to their knowledge, none of the eleven has been assayed against PD-L1, so "non-binder" is a presumption. The set was matched to the formats of the known binders. Seven bind unrelated targets: one single domain of caplacizumab, the single-chain Fv brolucizumab, an anti-EGFR adnectin, the anti-HER2 DARPin H10-2-G, the anti-HER2 affibody ZHER2:342, an anti-CTLA-4 anticalin and the de novo interleukin-2 mimetic Neoleukin-2/15. Four are folded proteins with no binding role: Top7, α3D, the protein G B1 domain and ubiquitin.